Someone who hits a bug while working with Claude Code inside VS Code can report it without leaving the extension. Two clicks get there: first the `/` control in the prompt box, which shows the command menu, and then the item labeled **Report a problem**. This path is available from Claude Code v2.1.229 onward. If the item is nowhere in the list, an organization policy that disables product feedback is one cause, since such a policy removes it.